To see all of the Access Transparency events committed for an organization, read the log itself and do not infer the set from the Activity Feed. Proving inclusion for each event that the feed delivered leaves open whether the feed listed everything the log holds. In the beta transparency log on Claude Platform's Compliance API, each committed event is stored as a leaf, and the resources that contain all of the leaves are the entry bundles.